**Q: My CLAUDE.md has grown for months and I've connected a pile of MCP servers. More instructions and tools can't hurt Claude Code, can they?**

They can. A `CLAUDE.md` file that is large or out of date takes up context, and so do MCP tool definitions. Both can also steer responses, so stale instructions are worth checking when quality drops with no error.

Two commands inside Claude Code help you find the weight. The `/doctor` checkup flags oversized memory files and unused extensions. The `/context` command shows how many tokens MCP tools use. Your version matters for the first one: before v2.1.205, `/doctor` opened a diagnostics screen that flagged oversized memory files and subagent definitions.